So that a founder email sounds like the private equity professional sending it, Claude is told to look at that person's earlier outreach, if any exists, and follow its tone and style. Searching Gmail "sent" emails for keywords like "reaching out", "introduction" and "partnership" is the stated way to locate samples. Anthropic's deal-sourcing skill, in the anthropics/financial-services repository, calls this practice voice matching.